To decide whether a marketplace plugin is pre-installed, offered, required or hidden across a Claude Team or Enterprise organization, an owner works from the "Inventory" tab of Organization settings > Plugins & skills. The menu button at the end of the plugin's row contains "Default access," and the choices are listed under Install. Members pick up the change at their next session or the next time their plugins refresh.